Claude Tag keeps an audit record of work done under agent identity, the model in which Claude uses its own accounts. Every routine, memory write and network call made with agent credentials is recorded. Because Claude acts under its own service accounts, those actions also land in the logs of each connected system.